Version v2026.7.4 of the package @modelcontextprotocol/server-filesystem is what runs beneath one of the extensions in the Claude plugin marketplace. A user who wants to know which package and release stand behind Claude's access to local files through that extension can take both from its listing. The extension in question is Filesystem, which allows Claude to read and write files on the local filesystem directly.